When retrieval happens decides how citable content should be delivered to Claude in the Messages API. If passages are already in hand, because they were fetched earlier or cached, they go straight into the user message as top-level content. If they must be looked up during the conversation, a custom tool returns them, giving a dynamic Retrieval-Augmented Generation flow. Both deliveries use the same block type, `search_result`.